**Q: How can I tell whether my NPS and Windy keys work before provisioning the road trip planner?**

Call both vendors with curl from your own machine. The setup walkthrough for Anthropic's road trip planner quickstart does this before the sandbox is involved. The National Park Service request is a GET carrying the key in an `X-Api-Key` header, while the Windy request is a POST carrying it in the JSON body's `key` field:

```bash
set -a; . ./.env; set +a
curl -sS "https://developer.nps.gov/api/v1/alerts?parkCode=acad&limit=1" -H "X-Api-Key: $NATIONAL_PARK_SERVICE_API_KEY" | head -c 300
curl -sS -X POST "https://api.windy.com/api/point-forecast/v2" \
  -H "Content-Type: application/json" \
  -d '{"lat":44.35,"lon":-68.21,"model":"gfs","parameters":["temp"],"levels":["surface"],"key":"'"$WINDY_API_KEY"'"}' | head -c 300
```

Each call should return JSON. A 403 at this point means the key is at fault, not the quickstart.